Whenever a request fails, the automation at an event ticketing company runs a home-made cleanup routine, on the theory that half the settings may have been applied. It just fired after an attempt to point a Claude workspace at the company's Amazon S3 bucket.

The error usually tells whether cleanup is needed. When an Admin API request to attach a customer-owned bucket fails in the Enterprise Frontier Safeguards (EFS) beta, check `error.details.error_code`. A request that fails with one of the documented attach codes changes nothing, unless its `message` lists changes that were saved. Examples of these codes are `human_review_on_with_external_storage`, `transcripts_storage_required`, and `storage_not_attachable`.

The developer rewrites the routine to read the code and the `message` first. For `human_review_on_with_external_storage`, which means Anthropic Human Review is on, the fix is to set `human_review` to type `disabled` in the same request.